One Docker Desktop setting turned on and another turned off are part of preparing a Mac to run Claude Managed Agents tool calls in a local sandbox. Host networking is the one to enable, and Enhanced Container Isolation is the one to disable. The hardware matters as well, because the machine has to use Apple silicon. These are the macOS requirements in the host check of the NVIDIA OpenShell quickstart, found in the anthropics/claude-quickstarts repository.